**`403 user_profile_not_billable` in Claude Platform linked billing (beta)**

`user_profile_not_billable` is an HTTP `403` error code that the Claude API returns in linked billing, the beta feature that bills requests to a customer's linked Claude organization. It has four causes, listed in the order to check them:

1. The credential on your request.
2. Operator-only authentication being turned off.
3. The customer's organization.
4. Something only Anthropic can see.

Linking the same organization again can fix only the second cause. Identify the cause first, and ask the customer to link again only when cause 2 calls for it.